**`user_profile_id` grouping in the Usage and Cost Analytics API**

The Usage and Cost Analytics API, which is in beta, gives a linked billing platform programmatic access to per-customer figures. Grouping results by `user_profile_id` breaks them out by customer, because the platform creates one user profile for each customer organization that pays. The API's usage endpoint returns tokens. Linked billing, also in beta, is the Anthropic feature that lets customers link their Claude Console organization to a platform's app and be billed directly for the Claude requests marked as customer-paid.